**Finding Claude's apps in the Microsoft Entra admin center**

A school district has approved Claude's Microsoft 365 connector, which lets staff ask Claude about their Outlook, SharePoint, OneDrive, and Teams content. Priya, the district's Microsoft Entra administrator, wants to review it, but she scrolls through **Enterprise applications** and can't spot the entry she expects.

The connector appears there as two apps:

* **M365 MCP Server for Claude**
* **M365 MCP Client for Claude**

If **M365 MCP Server for Claude** isn't in the list, Priya should remove the application type filter and look again.

Which app she opens depends on the job. To revoke a Microsoft permission, she opens **M365 MCP Server for Claude** and goes to **Permissions**. To limit who can connect, she changes both apps, assigning the same people and groups to each.